**Q: When is a launch review not enough? Is there a list of triggers for the deeper assessment in claude-for-legal?**

The `feature-risk-assessment` skill in the `product-legal` plugin of Anthropic's claude-for-legal repository lists five:

1. The launch review found a novel pattern, one not in the calibration table (the plugin's record of what your company blocks or waves through).
2. The launch review found something in the "usually blocks" category.
3. The GC or leadership asked "what's the risk here" and wants more than a one-liner.
4. The feature is in an area with active regulatory attention: AI, children, biometric or health.
5. Someone outside legal is worried and a structured answer would help.

When none of these applies, the launch review is enough. The skill's instruction for that case is "Don't generate paperwork for its own sake."